Nadia handles a museum's public posting on online networks, and she plans it in HubSpot. Her colleagues in fundraising talk about bringing customer records into Claude, and she wants to know whether the same connection has anything for her posts and their results.

The HubSpot integration for Claude, found in the Claude marketplace, includes four social media tools, the named functions it makes available to Claude:

- `get_social_channels`
- `read_social_posts`
- `manage_social_posts`
- `get_social_post_analytics`

By name, one concerns channels, two concern posts (one for reading and one for managing), and one concerns post analytics. They are part of the same integration that searches and updates contacts, companies, deals, tickets and campaigns, so Nadia would add it with the listing's "Add to Claude" link.